**In my Claude Messages API tool loop, can I strip out the progress-update blocks before the next request? I've already shown them to the user.**

No, keep them. Progress updates (beta) are short notes Claude writes between tool calls, and each one arrives as its own thinking block. Treat them like any other thinking block: append Claude's complete response to `messages`, then add your tool result. In Python, with a `response` from `client.beta.messages.create` that used `thinking={"type": "adaptive", "display": "updates"}` and `betas=["thinking-display-updates-2026-08-18"]`:

```python
messages.append({"role": "assistant", "content": response.content})
```

Passing `response.content` unfiltered carries the progress-update blocks along with the `tool_use` and text blocks. Displaying an update in your interface doesn't change this, because the block still belongs in the conversation history you send.